**Q: Last time I looked, User Profiles was a beta thing in the Anthropic C# SDK. Has that changed, and is there anything for tracking enforcement?**

It has changed. Version 12.59.0 of the Anthropic C# SDK, released on 2026-10-20, made User Profiles generally available. Enforcement features followed in two more releases within a day.

Version 12.60.0, also dated 2026-10-20, added organization webhook endpoints and user profile enforcement events. Version 13.1.0 (2026-10-21) added enforcement status, enforcement actions and a filter to user profiles.

The version you need depends on the job. The events need 12.60.0, while the status, actions and filter on the profiles themselves need 13.1.0. Reaching 13.1.0 from 12.x means crossing 13.0.0, which carried a breaking change for API version 2026-10-21.